Claude in Chrome, when a Gmail cleanup prompt asks to review before deleting, reports its findings for approval. It shows the flagged emails with counts by category and by sender, such as 312 emails from retailers and brands, of which 89 are Amazon promotions. It also lists what it left alone, for example emails from people or messages with attachments. It then asks whether to delete everything flagged or keep some senders. A user can answer, "Keep Morning Brew and the Figma updates. Delete everything else."